The on-call engineer, Noor, sees traffic to her company's prompt-approval service drop to zero after the service crashed several times. Her organization uses Inference hooks, in which Claude asks that endpoint for verdicts on prompts. The Claude Compliance API call `GET /v1/compliance/organizations/{organization_id}/settings` shows the state inside the `inference_hooks_configuration` value.

`circuit_breaker_tripped` is true when repeated endpoint failures have paused calls to the endpoint. During that pause, every prompt that would have been inspected is handled as one that got no verdict; `fail_mode` says whether such requests are allowed (`fail_open`) or blocked (`fail_closed`), though none are blocked while `shadow_mode` is true.

`enabled` says whether the endpoint is asked for verdicts, and it reads false while the breaker is tripped. A true value alone is not enough, because prompts are inspected only while `validate_prompts` is also true.